**Building a review screen for a flagged exchange**

A screen that shows reviewers a Safety Case's flagged exchange needs the message ID, the model, the request and the reply. In a beta Safety Cases API read, the first two are `details.message_id` and `details.model`. The request, including values like `max_tokens` and `messages`, sits in the stored `request`. The reply is the stored `response`, and the screen has to cope with `null` there, which signals that no response was stored. Both `request` and `response` live under `details.content`, whose `type` can be `create_message`.